**One generic helper agent with a long prompt covering reviews, tests and everything else. Good plan for Claude Managed Agents?**

When the sub-tasks need different skills, dedicated specialists are the better fit. In a Managed Agents multiagent session (beta), each specialist is its own agent, with its own model, a narrow `system` prompt and only the tools its job requires. A concurrency reviewer on `claude-sonnet-5-6` might get just `read`, `glob` and `grep`, while a test writer gets the toolset without the web tools so it can add and run tests. Create both first, then list their IDs in the lead's roster beside `{"type": "self"}`, which stands for a copy of the lead. In Python, the `subagents` block inside the lead's `multiagent` argument looks like this:

```python
"subagents": {"type": "enabled",
              "predefined_agents": [reviewer.id, test_writer.id, {"type": "self"}]}
```